**One system message is allowed at the top of `messages`, another isn't. Why?**

*I've read that a `system` message can't lead the array in the Claude Messages API, and also that it can. Which is true?*

Both, depending on what the message holds. A `role: "system"` message that carries content, meaning `text`, `tool_addition` or `tool_removal` blocks (tool changes are in beta), cannot be the first entry in `messages`. This is invalid as entry zero:

```json
{"role": "system", "content": "You are a travel planner."}
```

Instructions meant to hold from the very start belong in the top-level `system` field. The exception is an effort-only message: its content is empty, it only sets the effort level, and it renders nothing where it sits. That kind may come first.